**I edited my MCP tunnel proxy config and ran `docker compose up -d`, which should pick up the change, right? Nothing seems different.**

No, `docker compose up -d` alone won't apply it. Compose does not recreate the container when only a file's contents have changed, and mcp-proxy, Anthropic's proxy in an MCP tunnel stack, does not hot-reload its `config.yaml`. The only thing it reloads while running is the certificate at `tls.cert_file`.

The `/create-docker-mcp-tunnel` command in the mcp-tunnels plugin says config changes always need an explicit restart:

```bash
docker compose restart mcp-proxy
```

That applies to edits such as a corrected `tunnel_domain` or a new entry in `routes`.